A Model Context Protocol (MCP) request that supplies everything the server needs, with no dependence on state left by earlier requests, is called self-contained. Wherever this is possible, it is how a request must be designed under the top-ranked principle of SEP-2575, "Make MCP Stateless" (created 2025-06-18). The proposal names that principle "Prioritize Stateless-ness" and places it ahead of its other two options in order of preference.